An audiobook producer divides each title among cooperating agents: one builds a pronunciation guide, another writes chapter summaries. The developer hopes to give each its own allowance, and is surprised when a run that has hit its limit is still asking for approval of a tool call.

A multiagent session in Claude Managed Agents has one session budget shared across all threads, with no per-thread caps. Each thread's consumption is priced at the model that served it, and threads pause independently.

The approval request appears because a pending tool ask outranks the cap. With one thread at `requires_action` and another at `budget_reached`, the session level reports `requires_action`. The app answers the ask as usual, since settle events (those resolving in-progress work, such as `user.tool_confirmation`) are not blocked. New work still waits until the budget is changed or removed.